A report that quietly leaves out a schedule move gives the false impression that "nothing needed to move." To prevent that reading, a plant lacking both the schedule export and routing or changeover data still sees the exception and its effect on commitments, plus a statement that missing schedule data is why no move was proposed. The rule rests on `absent-is-not-zero.md`, a shared file in Anthropic's Claude for Manufacturing plugin, and it is applied by the plugin's daily-production-report skill.